The Claude apps gateway received a Deny button on its sign-in approval page in Claude Code 2.1.290. Pressing it ends the pending sign-in, and the terminal that was waiting on it stops within seconds. That release also changed the gateway's logging: during the last 30 days before the certificate it presents to the identity provider expires, the gateway logs a warning.